`KillUserProcesses` is a systemd-logind setting that affects Claude Desktop SSH sessions on a Linux remote machine, where Claude Code runs your task. If it's `yes` and applies to your user, the machine ends your processes when the SSH connection closes, and the task stops. Ask the machine's administrator whether that's the case, and if it is, ask them to exempt your user.